**We run Claude Code on Windows through Bedrock. After an update it started using PowerShell, and it seems to ignore our execution policy. Can I turn either off?**

Both behaviors came from Claude Code 2.1.143 (May 15, 2026), and each has its own opt-out.

That release made the PowerShell tool pass `-ExecutionPolicy Bypass`. To opt out of the bypass, set this environment variable:

```
CLAUDE_CODE_POWERSHELL_RESPECT_EXECUTION_POLICY=1
```

It also enabled the PowerShell tool by default on Windows for Bedrock, Vertex and Foundry users. To opt out of that default, set:

```
CLAUDE_CODE_USE_POWERSHELL_TOOL=0
```

Pick the first variable if you want to keep the tool but drop the bypass flag, and the second if you don't want the tool enabled.